Regex tool search (`tool_search_tool_regex_20251119`) in the Claude API matches a Python `re.search()` pattern against four fields of each tool: its name, description, argument names and argument descriptions. If an expected tool isn't found, start by reading all four. Then try the pattern locally in Python:

```python
import re; re.search(r"your_pattern", "tool_name", re.IGNORECASE)
```

Upper or lower case can be dropped from the list of suspects, since the matching is case-insensitive.